Sailors get a morning weather briefing from a small Java service that calls Claude. Its author spotted a field in the response JSON that has no getter on the SDK's response class, and wrote a second JSON parser just to fish that single value out of the raw body.

The Anthropic Java SDK already offers a way to reach such values. Its classes are typed for the documented Claude API, so a property that is undocumented or not yet supported has no dedicated accessor. To read undocumented response properties, call the `_additionalProperties()` method, whose name starts with an underscore. With it, the briefing service can drop the duplicate parser, keep using the typed accessors for documented fields, and pick up the extra property from the same parsed response. The request-side counterparts are `putAdditionalHeader`, `putAdditionalQueryParam` and `putAdditionalBodyProperty`.